One AI use case can look different under different regimes. A tool rated low risk under the Australian AI Ethics Framework may be high-risk under the Colorado AI Act when Colorado residents are affected. Use in hiring decisions affecting NYC residents brings a bias audit requirement under NYC LL144. Approval under US law can coexist with an EU AI Act Article 27 FRIA triggered if EU residents are affected, so Claude would ask to confirm whether any affected individuals are in the EU. These are the sample conflict flags in the use-case-triage skill of Anthropic's ai-governance-legal plugin.